# AI Fluency and the 4D Framework

AI Fluency is the ability to collaborate effectively with AI tools such as Claude. It covers more than knowing which buttons to click: a fluent user has developed the judgment to use AI well across different situations.

The 4D Framework for AI Fluency divides that ability into four core competencies. It was developed through a research collaboration between Professor Rick Dakan of Ringling College of Art and Design and Professor Joseph Feller of University College Cork.

**Delegation** is deciding which work humans should do, which work AI should do, and how to distribute tasks between them. It includes understanding your goals and the AI's capabilities, and making strategic choices about collaboration.

**Description** is communicating effectively with AI systems. It includes defining outputs clearly, guiding the AI's process, and specifying the behaviors and interactions you want. A prompt that sets the stage, defines the task and specifies rules is rooted in Description.

**Discernment** is evaluating AI outputs, processes, behaviors and interactions thoughtfully and critically. It includes assessing quality, accuracy and appropriateness, and determining where improvement is needed.

**Diligence** is using AI responsibly and ethically. It includes making thoughtful choices about AI systems and interactions, maintaining transparency, and taking accountability for AI-assisted work.

Troubleshooting an unsatisfactory reply from Claude draws on Discernment and Diligence. A free AI Fluency course explores all four competencies in depth, with practical exercises and real-world applications.